**Q: I already have a theory about why users churn. If I run /synthesize-research on my interview notes, is it meant to build the case for that theory?**

No. The synthesize-research skill, part of Anthropic's product-management plugin in the GitHub repository anthropics/knowledge-work-plugins, instructs Claude to "Let the data speak" and not to force findings into a predetermined narrative. Your theory still has a place, since the skill's intake step has Claude ask whether you are investigating a specific question or hypothesis. The instruction is that the findings come from what the interviews, surveys and feedback show. If your notes point to a different cause of churn than the one you expected, the skill directs Claude to report what the data shows instead of bending it to fit your story.